To save time, a developer gives a changelog-writing agent the same GitHub token she uses herself, plus an admin key for the company blog. The agent only needs to read commits and create drafts.

Storing these in a vault on Claude Managed Agents (beta) does not shrink what they permit: the agent can do anything the key allows. The limit has to be set at the service that issued the key, so the blog key should carry only the permissions the agent needs.

For the mounted GitHub repository, the right choice is a fine-grained token with the minimum permissions. Code in the sandbox can use that token to fetch from and push to the mounted repository for the whole session. Write access is granted only if the agent must push, and this agent only reads commits, so it does not get write access.